# Code review: managed settings for Claude Desktop's browser and previews

**Goal of the change:** stop scripts in HTML previews from SSH and WSL sessions in the Code tab, and turn off Claude's tools on external pages.

```json
{
  "disableRemotePreviewScripts": "true",
  "browserExternalPageTools": "disabled"
}
```

**Comment 1: wrong type.** The first value is a string. It has to be the JSON Boolean `true`:

```json
{
  "disableRemotePreviewScripts": true,
  "browserExternalPageTools": "disabled"
}
```

**Comment 2: right key for the second goal.** `browserExternalPageTools` lets users keep visiting external sites in the Browser pane while Claude's tools can't read or act on them. `disableBrowserExternalNavigation` would block external sites for users as well as Claude.

**Comment 3: wider reach than the Code tab.** Cowork and chat use the same built-in browser. There, `"disabled"` stops Claude's tools from opening, reading or acting on pages, including localhost pages, though users can still browse. Had you set `disableBrowserExternalNavigation` to `true`, that browser would be off for everyone in Cowork and chat, localhost included.

**Comment 4: first managed settings on a computer.** If the computer that runs Desktop receives no Claude Code managed settings yet, also set `parentSettingsBehavior` to `"merge"`. On Windows, creating a managed settings file also removes WSL sessions until you allow them.

**Comment 5: add a test plan.** After restarting Desktop:

- Open an HTML file from an SSH or WSL session in the Browser pane. Scripts still run if the notice above the preview doesn't mention scripts.
- Select **Files** and open the same file from the file tree. After a few seconds there should be no **Preview** (eye icon). A displayed page or a remaining **Preview** means scripts still run.

On failure, recheck the key's location, its value and Desktop's version: v5.1231.0 or later for the Browser pane, v7.37095.0 or later for the file pane.